# Worked example: migrating 620 accounts into a Claude for Teachers organization

A US K-12 district has set up its Claude for Teachers organization, a free Claude Enterprise organization, and verified its email domain. The technology director expects 620 existing Claude accounts on that domain to migrate.

**Sign-in comes first.** She connects the district's identity provider and switches on three settings: Require SSO (single sign-on), SCIM provisioning (just-in-time, or JIT, is the alternative), and Restrict organization creation. The last one stops district emails from creating personal Claude accounts. With automatic account creation on, email invitations are disabled.

**Seats come next.** A new organization is limited to 500 seats, which is 120 short of her estimate. Enough seats should be in place before migration starts, so she opens Organization settings > Members and clicks "Request more seats."

**Migration follows.** Once the seats cover everyone, she clicks "Migrate accounts" using the district's domain, and a 30-day window begins. Every existing Claude account on the domain is notified, individual Claude for Teachers accounts included. Three teachers respond differently:

- The first brings what he can into the organization, knowing that not everything can move.
- The second starts fresh.
- The third does nothing. Her account closes at the deadline and is deleted along with its data, per Anthropic's data retention practices.

Because of that third outcome, the director asks all teachers to export and download their data before the deadline.

**A later hire needs no migration.** A teacher who joins afterward signs in with SSO and lands in the district's organization directly.